**Opening a support ticket about a failed spend limit call. What identifier do they want?**

*Hand-rolled cURL script for Claude Enterprise. I'd also like to rule out a header mistake first.*

Quote the `request_id` from the error response body. Spend Limits API errors follow the standard Claude API error shape, so capture the body when a call fails.

As for headers, every request to the Spend Limits API must carry `anthropic-version`. In cURL you add it yourself, next to `x-api-key` holding your Enterprise Admin API key. The SDKs and the `ant` CLI send `anthropic-version` for you. Check the key's scopes too: `GET` endpoints need `read:spend_limits`, while `POST` and `DELETE` endpoints need `write:spend_limits`.